**My understanding is that in a grades 3–5 ELA lesson from `k12-lesson-plan-creation`, kids write something down before they talk, and the vocabulary words come back later. Do I have that right?**

Yes on both counts. In the grades 3–5 English language arts arc of Anthropic's `k12-lesson-plan-creation` skill, the Discussion phase uses Think-Write-Pair-Share, a routine in which all students write before speaking. The questions progress from general understanding to key details, then to vocabulary/structure, and finally to author's craft. The Vocabulary phase comes next and covers 2 Tier 2 words, presented with their context from the text. Students then use those same words in the writing task.